A developer who changes an MCP-app widget, restarts the server and still does not see the edit should quit the host application completely (⌘Q or Alt+F4) and launch it again. Restarting the server alone may not be enough, since the host caches UI resources. The symptom, "Widget edits don't appear after server restart", is one row in the problem-to-fix table of the iframe-sandbox reference in the `build-mcp-app` skill of Anthropic's mcp-server-dev plugin.